**Q: Some of our Claude Desktop EDR install failures just say `unknown`. Did the sensor install or not, and is there anything else to go on?**

The event can't settle that: the script may or may not have run. Kind `unknown` means Claude Desktop couldn't learn the result of the EDR (endpoint detection and response) install, because Claude's virtual machine didn't answer in time, stopped or restarted, or gave an answer the app doesn't accept. Common reasons are `deadline_exceeded`, `vm_stopped` and `malformed_status`. Two attributes on the failed event add detail. For `malformed_status`, `edr_malformed_check` names the check that the VM's answer failed. For a run that was cut off, `edr_last_observed` holds the last state Claude Desktop saw.